Reviewing a pull request for a property-listing assistant, a PHP developer sees the OpenTelemetry setup written in code and proposes deleting one line from the builder chain. He assumes that the piece responsible for carrying trace information in request headers comes by default.

That line should stay. The piece is called a propagator, and when OpenTelemetry for PHP is built in code, it registers no propagator. The setup for tracing Claude API calls through the Anthropic PHP SDK therefore sets one explicitly, using `TraceContextPropagator`:

```php
use OpenTelemetry\API\Trace\Propagation\TraceContextPropagator;
use OpenTelemetry\SDK\Sdk;

Sdk::builder()
    ->setTracerProvider($tracerProvider)
    ->setPropagator(TraceContextPropagator::getInstance())
    ->buildAndRegisterGlobal();
```

In this chain, `$tracerProvider` is the application's OpenTelemetry tracer provider, and `setPropagator()` receives the instance returned by `TraceContextPropagator::getInstance()`. Both are registered before the first Claude call to be traced.